Research questions reach Hannah, a staff attorney at a nonprofit, every week or two. She keeps a text file of standing instructions about memo layout and pastes it into Claude Cowork each time, and some weeks she forgets.

Saving her working folder as a project removes the need for that file. The working folder is the local folder that holds the research request, the relevant facts and a prior memo in her house format; she selects it in the Claude desktop app with **+ Add folder**. Once Hannah saves it as a project, her memo format, instructions and memory stay attached for the next question. Claude continues to read from the folder and to write each finished memo back to it.